**Protected paths in Claude Code**

A permission mode in Claude Code sets which actions Claude can take without asking you first. Ordinary file edits follow the mode's general rule, but a small set of paths is handled separately. These protected paths hold repository state and Claude's own configuration, and every mode has its own rule for writes to them.

In `default` (Manual mode) and `acceptEdits`, a protected-path write prompts you. In `auto`, it is routed to the classifier, a model that reviews actions in your place, and the classifier decides. In `dontAsk` the write is denied, and in `bypassPermissions` it is allowed.

The `plan` mode has three possible outcomes. The write can be allowed in an interactive terminal session that has bypass permissions available. Otherwise it goes to the classifier when the classifier reviews commands during planning, and it prompts you when the classifier does not.

Protected directories include `.git`, `.config/git`, `.vscode`, `.idea`, `.husky`, `.cargo`, `.devcontainer`, `.yarn`, `.mvn`, and `.claude`, the last with a few exceptions.

Individual files are protected too. Among them are the git files `.gitconfig` and `.gitmodules`, along with `.mcp.json`, `.claude.json`, and `.devcontainer.json`. The shell startup files on the list are `.bashrc`, `.bash_profile`, `.bash_login`, `.bash_aliases`, `.bash_logout`, `.zshrc`, `.zprofile`, `.zshenv`, `.zlogin`, `.zlogout`, `.profile`, and `.envrc`.

Consider a session in `acceptEdits`, where file edits normally run without asking. If Claude tries to change `.gitmodules` or a file under `.vscode`, you still see a prompt. The same write is denied in a `dontAsk` CI run.